A systems administrator at a publishing house manages both Macs and Windows PCs. After she adds a machine-wide registry value to block Claude-built apps, the per-user Claude values she set earlier on Windows stop taking effect.

Placement matters for the device policy (MDM) keys that control artifacts installed as apps (beta) in Claude Desktop. On Windows the keys go in:

```
HKLM\SOFTWARE\Policies\Claude
```

Once HKLM holds a Claude value, Claude ignores values under HKCU, so she moves all her Claude keys into HKLM.

On macOS she uses a computer-level profile with this domain:

```
com.anthropic.claudefordesktop
```

If a computer-level and a user-level profile both set the same key, the computer-level value applies. To turn a feature off, she sets the key to false on macOS or DWORD 0 on Windows. The keys need Claude Desktop 6.6395.1 or later on macOS and 6.6395.0 or later on Windows.